**A plugin's remote MCP server connects but its local one is refused**

In Claude Desktop on 3P, a Code session can connect to the remote MCP servers of a marketplace or user-installed plugin while refusing that plugin's local (stdio) servers. The same session turns away local servers that users define for Claude Code in `~/.claude.json`, a project's `.mcp.json`, or with `claude mcp add`. Plugins that the organization requires or installs automatically keep their servers. This behavior comes from setting `isLocalDevMcpEnabled` to `false` while leaving `allowedPluginMcpServers` unset.